An intern expects to spend an afternoon pasting paragraphs from a text file into Word and dragging in pictures one at a time. He asks whether the team's report workflow needs that from him.

According to the initiating-coverage skill, from the equity-research plugin in Anthropic's financial-services repository, no manual copy/paste is required. Phase B of its Task 5 report assembly copies the Task 1 company research and inserts charts, which makes up 40-50% of the report. Claude is told to open the Task 1 markdown file with the Read tool:

```
[Company]_Research_Document_[Date].md
```

It then identifies the parts of the file by their markdown headers:

```
## Section Title
```

Claude's DOCX skill converts each part to Word format and inserts the actual image files into the document.